Swapping a server's address or token and changing which of its tools Claude may use are edits to two different parts of a Messages API request. A new URL or new authentication belongs in the server definition, inside the `mcp_servers` array. A different selection or configuration of tools belongs in the `mcp_toolset` entry, inside the `tools` array. Both parts have to be passed on each request. This two-component design is how the beta MCP connector attaches remote Model Context Protocol (MCP) servers.